Each morning, an office manager at a cloud-backup provider retypes sales inquiries into a four-column spreadsheet. A developer offers to automate the job, provided every row has the same columns.

Claude's structured outputs fit because the reply follows a JSON schema sent with the request. The prompt asks Claude to extract the key information from the email. The schema has three string properties and one boolean, all required, with `additionalProperties` false, and it goes in `output_config.format`:

```json
{
  "type": "json_schema",
  "schema": {
    "type": "object",
    "properties": {
      "name": {"type": "string"},
      "email": {"type": "string"},
      "plan_interest": {"type": "string"},
      "demo_requested": {"type": "boolean"}
    },
    "required": ["name", "email", "plan_interest", "demo_requested"],
    "additionalProperties": false
  }
}
```

Given "John Smith (john@example.com) is interested in our Enterprise plan and wants to schedule a demo for next Tuesday at 2pm," Claude Opus 5.6 (`claude-opus-5-6`) returns exactly those four keys:

```json
{"name":"John Smith","email":"john@example.com","plan_interest":"Enterprise","demo_requested":true}
```